When a response from the Claude API leaves the HTTP client, it can reach hook B, then hook A, and only then the Anthropic SDK, which hands a result to the calling code once the last attempt is done. This reverses the outbound route: calling code, SDK, A, B, HTTP client. The two hooks in this picture, A and B, are Anthropic SDK middleware, code that runs around the sending of a request.